**Q: Does Anthropic have anything that walks through pulling public sequencing data from NCBI and getting it ready for nf-core?**

Yes. Anthropic's knowledge-work-plugins repository on GitHub contains a bio-research plugin, and inside that plugin is a skill named nextflow-development. One of that skill's reference files is titled "GEO/SRA Data Acquisition" and sits at `bio-research/skills/nextflow-development/references/geo-sra-acquisition.md`. It explains how to download raw sequencing data from NCBI GEO/SRA and then prepare that data so an nf-core pipeline can run on it. The bio-research plugin itself can be used with Cowork or installed directly in Claude Code.